`ListAgents` is a built-in Claude Code tool, and it follows the subagent tool filters like any other built-in tool. A subagent running in the foreground inherits it in sessions where cross-session messaging is enabled. A subagent running in the background doesn't keep it. Because background is the default way for subagents to run, a subagent started with the default goes without `ListAgents`.